Tracing dependencies across systems, finding where something is implemented and understanding code patterns all involve moving through a company's internal code repositories. The Glean plugin for Claude assigns that work to an agent that relies on Glean code search to get around those repositories. The agent's name is codebase-navigator.